**Q: What does "BYOS" mean in Zoom's Video SDK? I ran into it while browsing a Claude plugin.**

BYOS stands for Bring Your Own Storage. It is a Zoom Video SDK feature that saves cloud recordings directly to your own Amazon S3 bucket, so no downloading is required on your side. Zoom uploads the session's recording files, such as .mp4, .m4a and .txt, and gains access to the bucket through either an IAM role or an access key.

What you saw is a use-case guide in the Zoom plugin for Claude, a plugin for planning, building and debugging Zoom integrations. It lives in the partner-built folder of the anthropics/knowledge-work-plugins GitHub repository.